A junior engineer at a newsletter-drafting service volunteers to handle Anthropic's safeguards agreement herself, using a walkthrough that a friend followed for Google Cloud. She isn't an admin, and the service runs on Claude Platform on AWS.

Two things need to change. First, accepting the Enterprise Frontier Safeguards (EFS) terms is an admin's step, so she hands it to one. That person goes to the Grants or Programs page in the Claude Console and clicks **Open Verification Portal**.

Second, the instructions after that click are specific to the platform. One set is "Accept the terms on Claude Platform on AWS" and the other is "Accept the terms on Claude Models on Google Cloud (Anthropic managed)". The friend's notes cover the second, while this service needs the first. After acceptance, the company asks its Anthropic account team for the remaining setup steps.